Sending OpenTelemetry spans from all of an organization's workspaces to one collector takes a body with two fields on the Claude API: the collector's base URL in `endpoint_url` and `"type": "all"` under `workspaces`. The new destination starts as `enabled`, and an organization can have at most 10, disabled ones included.

```bash
curl https://api.anthropic.com/v1/organizations/telemetry_destinations \
    -H 'Content-Type: application/json' \
    -H 'anthropic-version: 2026-10-21' \
    -H "Authorization: Bearer $ANTHROPIC_API_KEY" \
    -d '{"endpoint_url": "https://gateway.example.com", "workspaces": {"type": "all"}}'
```

This calls the beta Create a Telemetry Destination endpoint.